**Citations with plain text documents**

Claude's citations feature works with plain text documents as well as PDFs. For plain text, the document block's `source` has type `text` and media type `text/plain`, and `data` holds the text itself. The `title` and `citations` fields are added in the same way as for a PDF. In Python, for Claude on Google Cloud's Vertex AI:

```python
{
    "type": "document",
    "source": {
        "type": "text",
        "media_type": "text/plain",
        "data": article_text,
    },
    "title": "earth article",
    "citations": { "enabled": True }
}
```